At a cooking school that runs live classes through an embedded Zoom meeting, the developer notices that a student who drops out and comes back is marked present twice. She wants to know how her handlers should be written. The Zoom plugin in Anthropic's knowledge-work-plugins repository covers this in step 4 of its Meeting SDK Web Component View preflight runbook, "Confirm Event/State Handling". It gives three checks:

- Correlate meeting/session state changes with participant identity and role.
- Handle reconnect and waiting-room transitions explicitly.
- Keep callback, promise and event handlers idempotent to avoid duplicate actions.

An idempotent handler has the same effect whether it runs once or several times. For her attendance code, that means tying each state change to who the participant is and what role they hold, treating a reconnect as its own case, and making a repeated event harmless.